**Q: Hi! I'm pretty new here, and someone told me our admin hooked Claude up to GitLab. Is there a quick way to find out whether that works in the channel my team uses?**

Ask Claude in that channel:

```
@Claude what can you access from this channel?
```

If the Claude Tag GitLab connector applies there, the reply includes GitLab, which confirms the connector is active for that channel. A connector is how Claude gets access to a service; for GitLab, it holds the personal access token of a GitLab account set up for Claude. Ask in the channel you care about, because admins can restrict GitLab to only some channels. For a further check, ask Claude in the same channel to list the open issues in one of your GitLab projects.